A platform engineer at a logistics company wants Claude to reach the shipment-tracking tools that run as MCP (Model Context Protocol) servers inside her Kubernetes cluster, and she does not want to open any inbound ports. MCP Tunnels, in private beta, connects Claude to MCP servers in a private network over an outbound-only connection.

She generates a Tunnels API token at claude.ai → Organization Settings → Connectors → Tunnels API, adds at least one route to the chart's `values.yaml`, and installs into a dedicated namespace. The `read -rs` command hides the token while she pastes it.

```shell
read -rs API_TOKEN && export API_TOKEN

helm install mcp-tunnel \
  oci://us-docker.pkg.dev/anthropic-public-registry/charts/mcp-tunnel \
  --version 0.1.0 \
  --namespace mcp-tunnel --create-namespace \
  -f values.yaml \
  --set api.token="$API_TOKEN"
```

As soon as the install completes, she revokes the API token. The gateway does not need it at runtime.